**The Turn on offer in Claude Science on Windows**

**Turn on** is the button a Claude Science chat shows when it offers to run code directly on a Windows PC that can't run the virtual machine, the isolated environment Claude Science uses by default. Selecting it lets code run on Windows itself. This path needs Claude desktop app version 19.39161 or later, and on Team and Enterprise plans an Owner must allow direct running. Keep in mind that your files get weaker protection this way than they would inside the virtual machine.